# Pairing session: "Is this customer approved for EFS yet?"

Two engineers at a platform that serves Claude to businesses are finishing a customer's onboarding to Enterprise Frontier Safeguards (EFS).

**Ines:** I marked the user profile as eligible a minute ago. The Claude Console said **Pending**, and now it says nothing.

**Tomas:** The Console has labels for **Pending** and **Rejected** only. It displays nothing for an approval, so ask the API. Retrieve the profile with `GET /v1/user_profiles/{id}` and read `programs.efs`. With the Python SDK:

```python
client = anthropic.Anthropic()

profile = client.user_profiles.retrieve(profile_id)

print(profile.programs)
```

**Ines:** Which part of the output matters?

**Tomas:** Start with `programs.efs.status`. It is `pending`, `active` or `rejected`.

**Ines:** Mine is `active`. So Anthropic approved them and I can move on?

**Tomas:** Approved, yes. Moving on has a second condition: the `storage` and `human_review_exemption` features have to be `active` as well.

**Ines:** `storage` is `active`, but `human_review_exemption` reads `inactive`.

**Tomas:** Then hold here and retrieve the profile again. If a feature stays `inactive`, it becomes a troubleshooting case, and we follow the fix for a feature that stays inactive.

**Ines:** Second retrieval: both features are `active` now. Anything else before I close the approval step?

**Tomas:** Check who holds the key and bucket. For a customer who holds their own, setting up that customer's bucket and key is what comes next.

**Ines:** This one holds their own, so I'll open that setup now. Our Go service will need the same check later.

**Tomas:** The names are capitalized there. Go and C# use `Programs.Efs` and `Programs.Efs.Status`.